Eight memory stores per session and 10,000 memories per store are the ceilings for Claude Managed Agents memory as given in Anthropic's launch-your-agent skill. Individual memories are also meant to stay small and focused as files. The skill attaches these constraints to its interview question about what an agent should remember, and it has Claude observe them without raising them as a topic.